**`ANTHROPIC_API_KEY` with LlamaIndex's `AnthropicMultiModal`**

`ANTHROPIC_API_KEY` is the environment variable that carries the Claude API key in the Claude Cookbook's LlamaIndex notebook "Multi-modal" from March 2024. The notebook assigns it in Python through `os.environ`, with a placeholder string that the reader replaces with a real key. That assignment runs before `AnthropicMultiModal`, LlamaIndex's class for sending images to Claude, is instantiated.

```python
import os
os.environ["ANTHROPIC_API_KEY"] = "YOUR Claude API KEY"
```